Version v2.1.331 is the earliest Claude Code release that supports skills delivered by an MCP server, and later versions support them too. The supported places are the terminal and the Code tab of the Desktop app, with the VS Code extension described as rolling out as of Anthropic's November 24, 2026 announcement. The same capability is in beta in Claude, and its name is Skills over MCP.